**Practice exercise: can this setup use Claude's web fetch tool?**

Web fetch lets Claude pull in the full content of webpages and PDF documents. Decide whether each setup below is supported, then read the answer.

**1. A Messages API request with a `web_fetch` tool, on Claude Platform on AWS.**
Supported. The Messages API carries web fetch for all models on each listed platform: the Claude API, Claude Platform on AWS, Claude Models on Google Cloud (Anthropic managed), and Microsoft Foundry, whether hosted on Anthropic or on Azure. Azure hosting restricts the tool version, as item 3 shows.

**2. A Managed Agents agent that fetches pages, on Claude Models on Google Cloud (Anthropic managed).**
Supported. That platform, the Claude API and Claude Platform on AWS are the three where Managed Agents and the Messages API both provide the tool, with all models. In Managed Agents the tool is part of the agent toolset and lacks `max_uses`, `citations` and `cache_control`.

**3. `web_fetch_20260309`, chosen for cache bypass, on a Microsoft Foundry deployment hosted on Azure.**
Not supported. Such a deployment can fetch with any model through the Messages API, but solely with `web_fetch_20250910`. Cache bypass is missing there, as are response inclusion and dynamic filtering (Claude trimming fetched content with code).

**4. Using the tool's "Eligible" zero data retention status as evidence of HIPAA eligibility.**
Incorrect. The HIPAA status of web fetch is "Not eligible", which rules the tool out for workloads that require HIPAA eligibility. The zero data retention status is a separate one, and it has restrictions of its own for Covered Models.